Halfway through submitting a connector for his bike-rental platform, Joaquín reaches the fields that ask for a client ID and secret and realizes he has nothing to paste in.

He chose Anthropic-held client credentials (`oauth_anthropic_creds`), the Claude connector authentication type in which Anthropic holds an OAuth client that the developer creates. The preparation happens in his own authorization server, before he enters anything in the developer portal:

1. Create a confidential client for Claude, meaning a client ID together with a secret.
2. Register this redirect URI for it:

```
https://claude.ai/api/mcp/auth_callback
```

Joaquín then returns to the **How users authenticate** section, selects **Anthropic-held client credentials** under **OAuth client**, and enters the ID and secret. claude.ai on the web, Desktop, mobile and Cowork share this client. Claude Code doesn't use it and has to be planned for separately.